A team's branch protection and review rules stay in force when Claude proposes a bug fix from a channel, and the merge decision stays with an engineer. This follows from how Claude Tag operates: Claude edits a separate copy of the code that belongs to it, and the pull request comes from Claude's own GitHub account, so it passes through the repository's existing rules.